# Worked Example: Triaging an Incident with the New Relic Connector for Claude

This hypothetical scenario follows an engineer whose checkout service began failing after a release. Her team has connected Claude to New Relic through the New Relic connector from the Claude marketplace. Tools are matched to each step by their names.

**Locating the problem.** She asks Claude to find the checkout service. The connector can find entities, dashboards and related services, and it can review alert policies, open issues and incidents, so she has Claude look up what is currently open and which services are related.

**Analyzing it.** The connector's analysis covers errors, logs, transactions, golden metrics and deployment impact. Since the failures followed a release, `analyze_deployment_impact` fits her first question. For the symptoms themselves, the matching tools are `analyze_errors`, `analyze_entity_logs`, `analyze_transactions` and `analyze_golden_metrics`.

**Widening the search.** If the cause lay elsewhere, other analysis tools would apply: `analyze_service_dependencies` for dependencies between services, `analyze_trace_anomaly` for an anomalous trace, `analyze_threads` for threads and `analyze_kafka_metrics` for Kafka. The connector also includes `analyze_github_newrelic_gaps`, which this incident does not call for. New Relic's Advanced Compute add-on is required for the connector's AI analysis tools.

**Reporting.** The connector generates alert insight reports and user impact reports, so she closes by asking Claude for one of each.

**Acting.** Because the connector is read-only, any change to New Relic, such as editing an alert policy, happens outside it. Throughout the session, Claude saw only the accounts and data available to her New Relic user.